# Worked example: getting an Azure Key Vault key working for CMEK

An administrator sets up a customer-managed encryption key (CMEK) in Azure Key Vault for a Claude Platform workspace. She clicks **Verify** in the Claude Console and sees **Connection failed**. A colleague suggests trying the Admin API's validate call, but that call runs the same check, as does **Add** on claude.ai, so she turns to the Azure causes.

**Timing.** She had created the role assignment moments earlier. New role assignments can take a few minutes to take effect, so she waits and tries again. It still fails.

**Key type.** The key turns out to be AES and shorter than 256 bits. Such a key fails verification, as does any unsupported key type. She creates a key of a supported type and adds that one in its place.

**Tag and network.** The organization tag has to be on the key's current version, so she sets it there. She also compares the vault's network rules with the vault settings Anthropic needs, since those rules can block Anthropic. Verification now passes.

**A later failure.** Weeks afterward, someone tightens the vault's IP allowlist, and requests begin returning a 400 with `cmek_key_network_blocked`. This code means the key management service's network access controls, such as a firewall or allowlist, blocked the request, and the key might be healthy. She allows Anthropic's published IP addresses in the vault's network rules. Had the configuration looked correct already, her next step would have been to contact Anthropic support.